A newly created scheduled task in Claude might act without asking anyone first. The reason is that scheduled tasks carry an approval mode of their own, so it is worth opening each one right after creation to see how the mode is set. Outside of scheduled tasks, whether Claude pauses for a go-ahead before changing a record or saving a draft in a connected tool depends on the user's permission setting.